Which control fits depends on what a developer wants to manage in a Claude API agent that thinks and calls tools. Restricting a single request calls for a per-request limit, and that is `max_tokens`. Guiding Claude across the entire sequence of calls and results, which together form one assistant turn ending in the full response, calls for a turn-level target, and that is a task budget. The wording differs for a reason: one is a limit on a request, the other a target that Claude is given for the turn.